An agent interested only in P1 incidents can narrow an MCP event stream with a filter argument such as `severity`:

```jsonc
"severity": { "type": "string", "enum": ["P1", "P2", "P3", "P4"] }
```

Subscription arguments can also be transforms, which alter payloads (`redact_pii` is one example), or any other configuration a server defines. SEP-3415 (2026-10-05, Final), the Events extension for Model Context Protocol revision `2026-07-28` onward, borrows the pattern tools use for their `arguments`: the valid ones are described by a JSON Schema in the event type's `inputSchema`.